The `edits` array of the `context_management` request parameter is where a Claude SDK tool runner (beta) gets set up for compaction at a token threshold. Add an entry of type `compact_20260112` to it. The API then summarizes the conversation at the threshold, and the runner automatically includes that summary in later requests, so the task can run beyond the context window. The `compact-2026-01-12` beta must be supplied when you create the runner, since the runner won't add it.